The night before a board meeting, finance analyst Kwame notices an error code in his summary total. He starts clicking backward from tab to tab, unsure how many other cells are damaged.

Claude for Excel, the spreadsheet sidebar available on all paid plans, replaces that hunt. One broken reference can cascade over several sheets, so Claude catches broken references, traces where they spread, and shows all the affected cells at once. Kwame sees the scope of the problem before he fixes anything.

Claude can also raise errors unprompted. In Claude Academy's HR headcount planning tutorial, the user only asked how the workbook's tabs connect. Claude flagged #REF! errors (Excel's marker for a broken cell reference) that nobody had asked about and mapped every cell they affected across three sheets.